### Where do the dates go when requesting a Claude usage report?

*I expected to send a JSON body with a start and end date, like my Messages calls. Is that how the organization usage report works?*

The reporting window goes in the query string. For the legacy Usage and Cost API's usage endpoint, you pass `starting_at` and `ending_at` as timestamps and add `bucket_width` for the aggregation interval. Two headers go with the request: `anthropic-version: 2026-10-21` and `x-api-key` holding your admin key. This cURL call returns a week of daily usage:

```bash
curl "https://api.anthropic.com/v1/organizations/usage_report/messages?\
starting_at=2025-01-08T00:00:00Z&\
ending_at=2025-01-15T00:00:00Z&\
bucket_width=1d" \
  -H "anthropic-version: 2026-10-21" \
  -H "x-api-key: $ANTHROPIC_ADMIN_KEY"
```

The endpoint is supported for Claude Console organizations and requires Admin API credentials, so a key scoped to one workspace won't work here.